**Where Claude prompt caching is available and what it combines with**

Prompt caching has support on every active Claude model, and it can run in the same Claude API request as other features, including tool use and vision. Two changes related to those features break the cache. The first is a modification of tool use settings. The second is a change in whether the prompt contains images, in either direction.